A support-operations manager has a spreadsheet showing which of four model setups answered the most test tickets correctly. Her finance lead looks at it and asks what each correct answer costs and how long a customer waits, and the sheet has no column for either.

The audit.md checklist in the eval-audit-and-sweep skill, from Anthropic's "Picking the Right Model" workshop in the anthropics/cwc-workshops repository, addresses this gap. It says pass rate alone rarely answers the user's real question, which is usually "what is the best quality I can get for a given cost or latency?" It directs Claude to confirm that each per-trial metric describes the model under test and not the test rig around it. The report should also list pass rate, cost per success and latency side by side for every arm, meaning every configuration compared, so the tradeoffs are visible.